**My app is hosted on Google Cloud and calls `api.anthropic.com` with an API key. So I'm on the Anthropic managed Google Cloud offering, correct?**

No. Requests sent to `api.anthropic.com` with an API key use neither Claude Models on Google Cloud (Anthropic managed) nor Claude Models on Google Cloud (Google managed). Both offerings use Google Cloud credentials, and their hosts differ from yours: `claude.googleapis.com` for Anthropic managed, and Agent Platform hosts such as `aiplatform.googleapis.com` for Google managed.

You can move those calls from your existing Anthropic organization to Claude Models on Google Cloud (Anthropic managed). That offering keeps the Claude API request format, with `model` in the body and the `anthropic-version` header, and its charges appear on your Google Cloud bill.